`--from-file=connect-token=/dev/stdin` makes `kubectl` read the connect token of a Claude Enterprise MCP tunnel from a pipe and save it in the `tunnel-connect` Secret. The connect token is the one that an Owner creates on the tunnel's page in claude.ai. In bash or zsh, create the dedicated namespace, then paste the token when prompted:

```bash
kubectl create namespace mcp-tunnel
(
  printf 'Connect token: '; read -rs TOKEN; echo
  [ -n "$TOKEN" ] && printf %s "$TOKEN" |
    kubectl -n mcp-tunnel create secret generic tunnel-connect \
      --from-file=connect-token=/dev/stdin
)
```

On success, `kubectl` answers with `secret/tunnel-connect created`. If your install has a different name, use it as the namespace. Any tunnel client that connects with this token can receive any request for the tunnel.